**Briefing for a budget owner: who bills us for Claude?**

The invoice depends on the route that engineering picks, and the route also affects features.

With the first-party Claude API, Anthropic handles billing and support, and developers get the latest models and features directly. It suits new integrations, teams that need full feature access and organizations that want to deal with Anthropic directly.

With a cloud platform API on AWS, Google Cloud or Microsoft Azure, Claude is integrated with that provider's billing and its IAM (identity and access management). This route suits existing cloud commitments, specific compliance requirements and consolidated cloud billing. Feature availability and timing differ by platform, so engineers should check the platform's own page.

Three cloud options show the differences.

- **Amazon Bedrock** runs on AWS and is partner-operated. Its documentation comes under two names: Claude in Amazon Bedrock (`bedrock-mantle`) and Claude on Amazon Bedrock (`bedrock-runtime`). It offers Claude Managed Agents and caps requests at 20 MB.
- **Claude Platform on AWS** is also an AWS route, but Anthropic operates it. Claude Managed Agents is available here too. Messages and Token Counting requests may reach 32 MB, and responses carry AWS's `x-amzn-requestid` next to the usual `request-id` header.
- **Microsoft Foundry** is the Azure route, operated by Anthropic. It takes Messages and Token Counting requests of up to 32 MB.

An AWS commitment therefore leaves two candidates, and the largest request that engineering expects to send can decide between them.